**Once we accept the Enterprise Frontier Safeguards terms on Claude Platform, does any organization get access, or is there a health-data restriction?**

There is a restriction. On Claude Platform, accepting the Enterprise Frontier Safeguards (EFS) terms gives access only to organizations that don't process protected health information (PHI). An organization that processes PHI doesn't get EFS by accepting them, and having a Business Associate Agreement (BAA) with Anthropic doesn't change that.

A BAA also narrows where EFS is offered. With one, EFS is not currently available on Claude Models on Google Cloud (Google managed) or on Amazon Bedrock. These limits apply when you plan to offer EFS to your customers, which is in beta and needs Anthropic's approval.